A security analyst spends most of each shift jumping between consoles to piece together a single warning, and he never gets time to go looking for attackers on his own initiative. Anthropic's case study on Panther describes an AI agent aimed at this problem. The agent, powered by Claude in Amazon Bedrock, is said to recognize patterns that analysts might miss. The case study also says it eliminates the "mental context-switching tax," meaning the burden on analysts who pivot between tools. It describes the agent as an analytical layer that works at machine speed with transparent, human-like reasoning. The result, according to the case study, is that security teams can focus on strategic threat hunting and incident response, areas where it calls human intuition and creativity irreplaceable.